An alert named "missing access" in a brewery's label-copy tool fires only on HTTP 403. A developer tries a model and a beta feature that the brewery's organization does not have. Both Claude API calls fail, and the alert stays silent.

Lacking access does not always produce a 403. Requesting a model that the organization cannot use is normally a 404 `not_found_error`, with a message starting `model: <id>`. Sending an `anthropic-beta` header value that the organization is not enabled for is a 400 `invalid_request_error`, with this message:

```
Unexpected value(s) `<value>` for the `anthropic-beta` header.
```

The alert can match those two messages as well, with a caveat: neither proves an access gap. A nonexistent model returns the same 404, and a nonexistent beta value returns the same 400. For models, `GET /v1/models` lists what the organization can use.